For easier log searching, the developer of a property-maintenance assistant adds a fresh UUID to the system prompt of every call. Prompt caching is enabled, the rest of the prompt never changes, and no error appears. Still, `response.usage.cache_read_input_tokens` reads zero on call after call.

That steady zero is the sign of a silent invalidator. The Claude API prompt cache works by prefix match: a single changed byte in the prefix invalidates everything after it. A new UUID in the system prompt changes the bytes each time. `Date.now()` in the system prompt does the same, as do keys ordered non-deterministically and a tool set that varies between requests.

The fix is to take the UUID out of the system prompt, check for the other three causes, repeat the request, and confirm in TypeScript:

```typescript
console.log(response.usage.cache_read_input_tokens); // should be above zero
```